Close to 90% of hires on one recruiting platform came from matches rated as good or great. The number is reported in Anthropic's case study of Braintrust, a small North American company whose AI-powered platform uses Claude to speed up hiring for clients and to help job seekers advance their careers.